Session changes in a commerce-agents service are persisted automatically at two moments: the end of a request, handled by the request dependency, and the end of a stream, handled by `stream_turn` from the example `host.py`. Route handlers therefore need no write-back code. Work that runs with no request around it, for example seeding or a fan-out, gets neither hook. `/scaffold-commerce-agent`, from the commerce-builder plugin in `anthropics/commerce-agents`, says such code must make its own `save` call.